**Our admin console has a list of apps Claude is allowed to touch. Does Claude Duet for Mac respect it, or is that list only for Claude Desktop?**

It respects it. Your organization's App access list applies to Claude Duet for Mac too, so it governs the apps involved in computer use, the beta feature in which Claude sees, clicks, and types in apps a member allows. There is one exception: the App access list doesn't apply when a member shares their screen on a call in Claude Duet. On Team and Enterprise plans (Enterprise is in private beta), computer use is off by default until an Owner or Primary Owner turns it on for the organization.